Amazon Bedrock accepts a user profile ID, which attributes a Claude request to one of your end customers, in the request body. On the requests that can carry such an ID, Bedrock responds with a `400` when the ID is malformed. Claude Models on Google Cloud (Google managed) treats a malformed ID the same way, though there the ID goes in a header.